Dozens of film crews share one Claude scheduling assistant. A single production, two hours into reworking its shooting calendar, needs a weather MCP server connected, and no other crew should see any difference.

Editing the shared definition is the wrong lever in Claude Managed Agents (beta). The agent is the saved config; updating it bumps the version for new sessions, while the running session keeps the version it pinned. The call that fits is `sessions.update()`, which changes `tools` or `mcp_servers` on one running session and leaves the agent object untouched. The developer uses it to add the weather server to that production's session alone.

There is a limit to plan around: `vault_ids`, the field that attaches vaults to a session, is accepted only at session creation. A vault that the production's run needs has to be passed to `sessions.create()`, because `sessions.update()` cannot attach it later.